Managed Agents support in the Anthropic C# SDK sits under `client.Beta`, matching the feature's beta status on Claude Platform. Three of its namespaces are `client.Beta.Agents` for agents, `client.Beta.Sessions` for sessions and `client.Beta.Environments` for environments. Those three are not the whole surface, because related namespaces exist alongside them under the same client.